**Q: We just redid our logo and colors at the bakery, and I use Claude's Small Business plugin for reports. Do I have to remember some special command to get them to match?**

No command is needed. Anthropic's Small Business plugin includes a skill called brand-style, which is meant to be used when you say something like "update my brand," "we rebranded," "change my colors" or "make the reports match our new look." It also covers delivery format, so "change how you give me reports" or "I want Word docs instead" belongs to the same skill. Those phrases are examples, and the skill's scope is anything about the look or format of what the plugin hands you. Telling Claude "we rebranded" fits your case.